The terminal of a developer building a crossword-clue generator in Python fills with records of each Claude call, yet the team's monitoring dashboard stays empty. She wonders whether Anthropic is supposed to forward those records somewhere.

In Anthropic SDK OpenTelemetry tracing, the work is split. The SDK emits spans inside the application. Delivering them to an observability platform is the job of the application's own OpenTelemetry exporter. Her setup uses a console exporter, which prints spans:

```python
from opentelemetry import trace
from opentelemetry.sdk.trace import TracerProvider
from opentelemetry.sdk.trace.export import ConsoleSpanExporter, SimpleSpanProcessor

provider = TracerProvider()
provider.add_span_processor(SimpleSpanProcessor(ConsoleSpanExporter()))
trace.set_tracer_provider(provider)
```

Printed output shows that the SDK is doing its part. To fill the dashboard, she replaces the console exporter with an OTLP exporter that points to her observability platform. The tracer provider, the object that creates spans and passes them to the exporter, then hands the SDK's spans to that exporter.